Pausing or archiving is how a Managed Agents deployment is stopped on Claude Models on Google Cloud (Anthropic managed). A deployment performs scheduled runs, and it does not re-check its creator's access on each of them. Access was verified when the deployment was created, so later revoking the creator's access in Google Cloud IAM does not end the runs.